**Four elements every differentiated social studies lesson carries**

Four components are mandatory, and all of them appear in the teacher plan. Two of them stay there: flexible-grouping language and per-level misconception notes. The other two also reach students, since the formative check goes on the per-level worksheet and the anchor activity for early finishers goes on all three worksheets. Anthropic's `k12-lesson-differentiation` skill groups these under rule R5, "Required pedagogical infrastructure," in its social studies reference file.